**`mcp_servers.url` in `anthropic_beta_agent`**

Each entry of `mcp_servers`, the list of MCP servers that an `anthropic_beta_agent` connects to in the Anthropic Terraform provider, requires a nested `url` block. That block has two optional attributes. `name` is a unique name for the server, 1-255 characters long, which `mcp_toolset` configurations reference. The inner `url` is the endpoint URL for the MCP server and is marked Sensitive. A server that no `mcp_toolset` in `tools` references is rejected.

```terraform
mcp_servers = [
  { url = { name = "docs", url = var.docs_mcp_url } }
]
```